# Questions about keeping Claude Code running under the HIPAA configuration

The HIPAA configuration is a Claude Enterprise organization setting for customers that handle protected health information and have a Business Associate Agreement with Anthropic.

**Can we freeze developers on one approved version?**
Not indefinitely. In organizations with this configuration, Anthropic's servers turn away requests from Claude Code and Claude Desktop versions below the minimum, and Anthropic moves that minimum up over time. Both apps have to stay updated.

**How will a help desk recognize an outdated install?**
In Claude Code, each request ends in an `API Error` that states the minimum version and the one the developer is running. Claude Desktop shows an **Update required** dialog saying that an update is needed to continue using the **Code** tab.

**Is there a complete settings example to start from?**
Anthropic publishes `settings-hipaa.json` and `README-hipaa.md` in the settings examples at github.com/anthropics/claude-code/tree/main/examples/settings. The JSON is a fuller `managed-settings.json`, the administrator-deployed settings file for Claude Code, covering sandboxing, a network allowlist, credential protections, and local data retention.

**Once that file is on every computer, are cloud sessions governed too?**
No. Managed settings deployed to computers never reach Claude Code cloud sessions. An organization whose developers will run cloud sessions has an Owner define their policy in server-managed settings, carrying over the keys from the managed settings file. Cloud sessions are part of the unified HIPAA configuration, aren't available under the earlier one, and aren't turned on just by applying the unified configuration.